A `sessions.create()` call for a multiagent session in Claude Managed Agents (beta) names the coordinator and none of its subagents. The roster, the list of agents available for delegation, is resolved from the coordinator's own `multiagent` config. When that coordinator has dynamic workflows on, the session should be given a `budget`. In this Python SDK call the amount is in cents, so `"2500"` means $25.

```python
session = client.beta.sessions.create(
    agent=orchestrator.id, environment_id=env.id, async_tools={"type": "enabled"},
    budget={"type": "limit", "max_list_cost": {"amount": "2500", "currency": "USD"}},
)
```